Halfway through a long session, a release manager wants Claude to see updated instructions from her team's Claude Code mod without starting over. On Claude Code v2.1.321 or later, the mod does this in two steps. First it invalidates the event so that its hook runs again:

```js
$.ui.invalidate('prompt.section'); // a system prompt section
$.ui.invalidate('tool.describe');  // a tool description
```

Then the hook returns the new text with the `breakPromptCache` field:

```js
// from the prompt.section hook
return { text, breakPromptCache: true };

// from the tool.describe hook
return { description, breakPromptCache: true };
```

The changed text reaches Claude on the next turn of the running conversation. There is a cost: the prompt cache starts over, which makes that turn slower and more expensive. She asks the mod's author to trigger the change only when the instructions actually differ.